`any` and `tool` are both `tool_choice` types that force tool use in the Claude API, and they differ in who selects the tool.

| Value | Requirement | Who picks |
| --- | --- | --- |
| `{"type": "any"}` | At least one tool | Claude |
| `{"type": "tool", "name": "..."}` | The named tool | The developer |

Each works only on a model that supports forced tool use, such as Claude Fable 5 or Claude Opus 5. Claude Fable 5.1 and 5.2, Mythos 5.1 and 5.2, Opus 5.5 and 5.6, and Sonnet 5.5 and 5.6 return a 400 for both.